**We're cleaning up after several shows, and I assumed the ADITUS Evo connector in Claude only deletes things one at a time. Is that so?**

No. Alongside its single-record delete tools, the ADITUS Evo MCP connector for the ADITUS Evo event platform has six bulk-delete tools in its Claude marketplace listing:

```
delete_events_bulk
delete_exhibitors_bulk
delete_articles_bulk
delete_article_groups_bulk
delete_selections_bulk
delete_ticket_badge_layouts_bulk
```

These cover events, exhibitors, articles, article groups, selections and ticket badge layouts. Five of those types also appear with a by-ID version, such as `delete_events_by_id` next to `delete_events_bulk`, so you can tell the two kinds apart by the `_bulk` or `_by_id` ending in the tool name.